Home brewers describe an off-tasting batch to a troubleshooting chat that opens on Claude Haiku 5.5. When the cause isn't obvious, the app moves the conversation to Claude Opus 5.6. The developer has been writing a recap by hand at that point, assuming the first model's reasoning would vanish.

For this pairing it carries over. Claude Opus 5.6 keeps reasoning from Claude Opus 5.5, Claude Sonnet 5.6, Claude Haiku 5.5, and earlier models in those classes. The app only has to keep sending the conversation's full history, thinking blocks included.

The rule is narrower for Claude Fable and Claude Mythos models: only Claude Fable 5.2 and Claude Mythos 5.2 pass their reasoning on. The API drops any thinking block that the model can't read, without billing for it. The transfer is also one-way, since Claude Opus 5.6's own reasoning doesn't carry over to any other model.